**We accepted the Enterprise Frontier Safeguards terms and set up a workspace. Where's the toggle to enable Access Transparency, and can we disable it later?**

There's nothing for you to flip. Access Transparency is the record you get whenever someone at Anthropic views your data. With Enterprise Frontier Safeguards (EFS) or Enterprise Data Controls, which is in beta on Claude Platform, it switches on automatically on Claude Platform, Claude Models on Google Cloud (Anthropic managed) and Claude Platform on AWS. It does so per workspace, and turning on EFS for a workspace is one of the triggers. You can't turn it off. Allow for a short delay too: recording begins within 2 hours after Access Transparency turns on.